A developer prototyping a real-estate listing writer wants to try the Claude API from an HTTP client. She has signed in to the `ant` command-line tool with `ant auth login`, and she has started hunting through hidden folders on her laptop for wherever the token might be stored.

The CLI hands over the token directly through one command:

```bash
ant auth print-credentials --access-token
```

It prints the access token of the active profile. If that token is expired or close to expiring, the command refreshes it before printing. She passes the printed value in the `Authorization` header as a bearer token. To check whose token she is about to use, she can run `ant auth status`, which confirms the organization and workspace that she is logged in to.